Claude Sonnet 4.6 matches Claude Opus 4.6 in the size of its tool use system prompt, the special prompt that the Claude API includes automatically in requests that use `tools`. Each model adds 497 tokens when `tool_choice` is `auto` or `none`. Each adds 589 tokens when `tool_choice` is `any` or `tool`, a difference of 92 tokens. The counts assume that at least one tool is provided, and they are added to the normal input and output tokens of the request.